The finance director of a nonprofit, Hassan, likes the idea of letting staff delegate work to Claude in Slack. His concern is the budget: a dozen people may be handing over tasks, and he wants a ceiling on cost instead of watching a spreadsheet and emailing staff when the total looks high.

Claude Tag is the product that brings Claude into a team's Slack workspace, and it allows a spend limit to be set. That gives Hassan a limit configured for the product in place of his manual monitoring. The guide "Set a spend limit" on claude.com covers the topic. He can ask whoever handles the Slack rollout to follow it along with "Set up Claude Tag", the setup guide on the same site.